**Why reasoning can't be retyped into a request**

A developer who copies the readable reasoning from a Claude API response into a new hand-built block gets a 400 error:

```text
messages.{i}.content.{j}.thinking.signature: Field required
```

The visible summary is only one part of what Claude returned. The other part is the signature, and streaming code loses it if the `signature_delta` event is discarded. These pieces make up a thinking block, which can't be written by hand and must be sent back from the response.